If pull request reviews arrive with too many 🟡 Nit comments, set an upper limit on how many one review may post. A line such as "Report at most five Nits per review" does this, and it helps the review stay actionable. The line goes in `REVIEW.md`, which Code Review in Claude Code uses as the repository's review instructions. Keep in mind that certain instructions depend on the root file being on a protected default branch.